**Four mistaken beliefs about Claude Models on Google Cloud (Anthropic managed)**

Claude Models on Google Cloud (Anthropic managed) is the Claude API operated by Anthropic and reached through a Google Cloud project. These misunderstandings about it send developers to the wrong place.

*"Everything runs through my Google Cloud project, so Google Cloud Support handles everything."* Its remit for this product has three parts: your Google Cloud account, access, and billing. You can reach it at https://cloud.google.com/support. Questions about Claude itself go to Anthropic Support.

*"Any failed request is the same kind of problem."* Two failures can look alike and still have different owners. If the trouble is access, for instance an identity that is not allowed to use the service, Google Cloud Support is the right contact. If the trouble is an API error, Anthropic Support is.

*"My rate limits are fixed."* A rate limit caps how much traffic you can send, and a team that needs more capacity can ask for higher limits. Anthropic's rate limits guidance for this offering explains how to make the request. Rate limits fall under Anthropic Support, even though billing falls under Google Cloud Support.

*"A model ID in my code will work indefinitely."* Anthropic retires older Claude models on a regular basis as safer and more capable ones launch. The model deprecations page at https://platform.claude.com/docs/en/about-claude/model-deprecations shows every API deprecation and the recommended replacements, so check it for any ID you have pinned, such as `claude-haiku-4-5-20251001`.